**Q: I added an admin provider block. Terraform will send organization resources to it automatically based on type, right?**

No. In Anthropic's Terraform provider, any resource without a `provider` line uses the default, unaliased block. When organization access lives in an aliased block, every organization resource or data source has to name that block itself:

```hcl
provider "anthropic" {
  alias           = "admin"
  organization_id = var.organization_id
  profile         = "admin"
}

resource "anthropic_workspace" "research" {
  provider = anthropic.admin
  name     = "research"
}
```

The `admin` profile comes from an organization admin running `ant auth login --profile admin --scope org:admin`. That login also makes `admin` the active profile, so run `ant profile activate default` afterward to put the default block back on a workspace login.